**Q: Never formally approved or rejected an AI use case. What goes in the ai-governance-legal registry?**

Your stated preferences, labeled as such. The use case registry is what the AI Governance plugin's triage skill checks a proposed AI use against, sorting it as approved, conditional or not approved. In Anthropic's claude-for-legal repository, the plugin's cold-start-interview skill tells Claude not to write that registry from generic positions. If your team has never formally approved or rejected a use case, Claude is to say so in the plugin config with this marker:

```
[POSITIONS FROM INTERVIEW — these reflect stated preferences, not formally reviewed policy. Treat as starting points.]
```

The config is the file at `~/.claude/plugins/config/claude-for-legal/ai-governance-legal/CLAUDE.md`.